An agreement that renews automatically can have a notice deadline that falls before the renewal, alongside its effective date, term and expiry. Collecting these, and every other date, deadline and notice window in the agreement, into a single dated list is the job of one skill in Propper, the Claude marketplace's e-signature plugin of that name. The skill is extract-contract-dates.